**Q: My `read_network` call in Anthropic's beta Messages API came back empty. So the page made no requests, right?**

Not necessarily. The browser tool `read_network` (`BetaBrowserReadNetworkToolUseBlock`) only reports requests recorded since the driver attached to the tab and since the last read. For a tab that predates attach, meaning it existed before the driver connected to it, an empty result does not mean there was no traffic. Requests already covered by an earlier read also fall outside the window.

When there are entries, you get one line per request, giving the method, URL, status, MIME type and timing. The only input field is an optional `tab_id`, which may be a string or null.